**Intake review: vetting a repository before an agent gets it**

A platform team that runs self-hosted Claude Managed Agents received a request to let an agent work on a game studio's tools repository. The reviewer's notes follow.

*Is a repository the right route?* Yes. The requester wants the agent to review the code, answer questions about it and leave edits on a branch for the team to review, which are the uses that Git repositories are meant for. The requester also mentioned a folder of spreadsheets that lives outside version control. Those files should go through moving data in and out of the session instead.

*Does the repository depend on unavailable features?* Partly. Art assets are stored in Git LFS, and the release routine pushes tags. Agents can't use Git LFS or SSH, can't push tags and can't delete branches. The repository has to be checked against the Git settings and limits, and tagging stays with a person.

*How will it be attached?* The client adds a `github_repository` resource when it creates the session, giving the HTTPS URL and an access token. The studio's host isn't GitHub, which is fine: this resource type is used for any Git host that the server allows.

*Certificates?* The host uses a private certificate authority. Listing the host in the settings file isn't the whole setup, since that authority must be trusted too.

*Who can commit?* Several outside contractors can. Each of them can instruct the agent through skills in `.claude/skills`. The requester suggested setting `git.repository_skills` to `false`, but that only stops the server from pointing agents to the skills, and agents can still read them. The committer list needs a review before the repository is attached.